**Worked example: pacing requests against a 60 RPM limit on the Claude API**

Suppose, for illustration, that an organization's Claude API rate limit is 60 requests per minute (RPM). A rate limit caps how many requests an organization can make over a defined period, in contrast to a spend limit, which caps its monthly cost. A job has 40 requests to send, and the developer fires all of them in the first two seconds, reasoning that 40 is below 60.

Some of those requests can fail with rate limit errors. The Claude API may enforce a limit over an interval shorter than a minute, so 60 RPM might be applied as 1 request per second. Under that enforcement, 40 requests in two seconds is a burst well beyond the permitted rate, even though the total for the minute stays under 60. Sending one request each second finishes the job in about 40 seconds and matches the finer-grained rate.

The developer's next idea is to wait for the clock to reach a new minute and then burst again. That plan assumes a counter that resets at fixed intervals, which the Claude API does not use. It applies the token bucket algorithm, in which capacity is replenished continuously up to the maximum limit. Capacity returns gradually, and the start of a minute brings no reset.

One caveat remains for the paced version. Claude API limits describe maximum allowed usage and are not guaranteed minimums, so the job should still handle a rate limit error if one arrives.